**Multicomputer environment (Claude code execution tool)**

A multicomputer environment arises when a Claude API request offers the code execution tool together with client-provided tools that also run code, such as the Bash tool or a custom REPL. The code execution tool runs inside Anthropic's sandboxed container. The client tools run somewhere else, in an environment that the developer controls. Variables, files and state do not carry from one to the other. A supported model such as `claude-opus-5-6` can sometimes choose the wrong tool in this setup, or act as if the environments shared state.